**Closing tunnels that srt's request filter cannot inspect**

Tunnelled traffic can hide its requests from `filterRequest`, the callback with which library consumers of the Anthropic Sandbox Runtime (srt) judge requests. srt can turn away all SOCKS CONNECTs, plus HTTP CONNECTs that either carry no TLS or would escape TLS termination, logging each as a violation. There are two costs: CONNECT-carried SSH, such as `GIT_SSH_COMMAND`, stops working through the proxy, and HTTPS is served only when `tlsTerminate` is set. The option for this is `network.refuseOpaqueTunnels`.